**Q: After updating Claude Code I got a notice that some safety check in auto mode is ending. I'm fairly new to this. Why am I seeing it, and does it matter for my hooks?**

That warning was added in Claude Code 2.1.339. It says that auto mode's built-in safety check is ending, and a server-side check is what replaces it. The warning shows in sessions that meet two conditions: they connect to Anthropic directly or through a gateway, and they don't get the server-side check.

Hooks have their own notice. Version 2.1.339 added a second warning, for sessions that connect to Anthropic directly or through a gateway, about what will change for hooks that edit tool input after the built-in check ends. It concerns you if your hooks edit tool input.